The Claude Cookbook memory notebook, published May 22, 2025, put the context window of the Claude 4 family at 200k tokens and named four challenges that this size does not remove. Long conversations or complex tasks can exceed the available context. Processing large contexts is expensive, because attention mechanisms scale quadratically. Similar tasks across conversations require the context to be re-explained every time. Earlier important information gets lost when the context fills up. The notebook addresses these with the memory tool (`memory_20250818`) and context editing.